An administrator hunting for a switch that enables tagging claude.ai projects from code won't need one. Whether a Claude Enterprise organization can do this depends on its eligibility, and an eligible organization already has access without turning anything on. The capability in question is the Admin API for project tags, currently in beta, which lets an organization's systems label projects with its own codes (a cost center or a client-matter number, for example) so that reports add up usage and cost by those codes.